Asynchronous communication is the preferred way to connect an orchestrator, the agent that delegates, with its subagents when using Claude Fable 5. The alternative, blocking until each subagent returns, is discouraged. Long-lived subagents, which keep their context from one subtask to the next, save time and cost through cache reads, and they avoid bottlenecking on the slowest subagent.